# A Tour of the Files Behind a Claude Eval Hill-Climbing Loop

When a Claude-powered app is improved by repeated rounds of change-and-rerun against a fixed eval, the loop leaves records behind. Each has a job that matters when something goes wrong.

**`_state.json` and the `vN/` directories.** Together these let a fresh session pick up exactly where an interrupted one stopped. Each `vN/` directory belongs to one round. State has to be written as each round ends; deferring it to the end of the loop defeats the purpose.

**The proposer's working artifacts.** The proposer/analyzer studies failures and suggests changes. When it runs as its own long-lived session, three things are stored under the flow directory, where the loop keeps its working record: the traces it was handed, the scores it was handed, and its rationale for every change. With these saved, recovery restores the proposer itself and not merely the numbers.

**`results.jsonl` and `errors.jsonl`.** These answer the spending question when cost is a guardrail:

```
cumulative spend = usage recomputed from the results.jsonl files
                 + billed usage of failed attempts in errors.jsonl
```

The second term matters because a failed attempt can still carry billed usage. The sum is checked against the agreed ceiling each round.

**The failure class on each attempt.** A zero alone does not say what happened, so each attempt is recorded with one of four labels:

- refusal
- harness-or-serving error
- timeout
- genuine failure

These labels allow zeros from safety refusals to be reported separately from zeros that reflect missing capability. An attempt killed by the harness is neither a refusal nor a capability miss, and it is kept out of both groups.